**The Mail endpoint inventory in the Zoom plugin**

Anthropic's knowledge-work-plugins repository on GitHub includes a partner-built Zoom plugin for Claude, which helps plan, build and debug Zoom integrations. Inside its rest-api skill is the file `references/mail.md`, an endpoint inventory for the Zoom Mail API. An endpoint inventory is a list of the HTTP methods and paths that an API exposes, and this one mirrors the official Zoom API Hub OpenAPI document for Mail.

The file names two addresses. Requests go to the base URL `https://api.zoom.us/v2`, and the canonical OpenAPI JSON is at `https://developers.zoom.us/api-hub/mail/methods/endpoints.json`. The methods and paths in the file are generated from the `paths` object of the Zoom API Hub document.

Its purpose is endpoint discovery and inventory. The skill's `../examples/` folder serves a different need, orchestration patterns, and the file says not to treat those examples as canonical for path names.

The inventory counts 41 endpoint operations over 26 path templates, grouped under 10 tags. All of them sit beneath `/emails/mailboxes/{email}/`.

| Tag | Operations |
|---|---|
| Drafts | 6 |
| History | 1 |
| Labels | 6 |
| Mailbox | 1 |
| Messages | 10 |
| Messages.Attachments | 1 |
| Settings | 2 |
| Settings.Delegates | 4 |
| Settings.Filters | 4 |
| Threads | 6 |

Operations outnumber path templates because one path can accept several methods. Messages is the largest tag, while History, Mailbox and Messages.Attachments each hold a single operation.